Subjectivity is a known pitfall in evaluating legal summaries from Claude. Summary evaluation is notoriously challenging because it often lacks clear-cut, objective metrics, which sets it apart from many other natural language processing tasks. Different readers value different aspects of a summary, so the assessment can be highly subjective. Teams therefore consider explicit criteria, such as factual correctness and readability, when assessing how well Claude performs.